**Q: So in the riv2025 coding agent demo, the frontend fell back to localStorage in issues #17 and #22 just because the API URL was never set, right?**

Yes. The CLAUDE.md of the archived `riv2025-long-horizon-coding-agent-demo` repository says the frontend defaulted to localStorage because `VITE_API_URL` was never set. It lists that as the first of three problems from those two agent runs. The second was that the agent never polled the deploy-state kept in AWS SSM, and CloudWatch showed zero log entries for "deploy", "ssm" or "apiUrl". The third was in CI/CD: the deploy-infrastructure workflow failed 3 times because build steps were missing. That workflow problem was fixed in commit `4a8867c`.